**Q: If a result is only an image, does the API save the tab state I attached and show it to Claude later?**

It doesn't. With the Claude API's browser use tool (`browser_toolset_20260801`), a result lacking a `text` block has its tab context neither rendered nor remembered. The Tab Context footer (the tab listing the API builds from your `browser_state` block) next appears on a result that carries both text and its own `browser_state` block.

To deliver a tab change on the `screenshot` result itself, put a short text block next to the image:

```json
{ "type": "text", "text": "Screenshot captured." }
```

One exception involves downloads. If the block's `state_changes` reports a download event, the API creates a text block for the download lines, and the footer comes after them as it would on any result with text.